**Claude answers without the image and no error appears**

If an app built on the Claude Agent SDK sends an image, sees no error, and gets a reply written without the picture, inspect the image blocks in the message. A block that lacks its `source` object fails quietly as far as application code is concerned. Claude is handed a text note where the image would have been and responds anyway. Each image block needs a `source` object. The substituted note reads `[Image could not be processed: image block has no source object]`.